**`error.details.error_code` in Activate External Storage**

`error.details.error_code` is the field of the response body where the Claude API's beta Activate External Storage method reports its own error codes, such as `storage_verification_failed` or `grant_required`. The method, `POST /v1/organizations/external_storage/{external_storage_id}/activate`, verifies pending External Storage, a bucket in the organization's own cloud account. Its specific codes are not the only possible failures: like any method of the Claude API, it can also return the general HTTP errors.